A ski resort's snow-report writer has begun failing to sign in to the Claude API a few times each morning. The on-call engineer suspects the app is sending the same identity token twice but wants evidence before changing code.

The evidence is in the Claude Console. The app authenticates through Workload Identity Federation (WIF), where a JWT signed by the resort's identity provider is exchanged for a short-lived Anthropic token. Identity tokens with a `jti` claim are single-use by default, and a rejected repeat exchange shows up on the authentication history page:

`https://platform.claude.com/keys/workload-identity?tab=history`

An entry with the reason `jti_reused` confirms that the JWT had already been exchanged. From there, the engineer can check the known sources of reuse: a retry loop resending a cached JWT, a refresh that reread an unrotated token file, or a restarted process presenting a token it had already spent.